**Polling interval for MCP tool discovery?**

*How often does the self-hosted worker re-check my MCP server's tool list? I can't find the refresh setting.*

There is no refresh setting, because there is no polling. In Claude Managed Agents (beta), a self-hosted sandbox worker that wraps an MCP server as custom tools works from declarations, not runtime discovery. The worker asks the server for its tools a single time, at startup (in Python, the `mcp_session.list_tools()` call made before `EnvironmentWorker` runs), and it cannot add tools to a session that is already running. The agent, for its part, knows only the `custom` entries declared in its `tools` array. A tool that appears on the server later stays out of reach until you declare it and restart the worker.